A platform lead keeps a short inventory of every add-on his developers use with Claude. One of them has asked for a plugin that works with the team's observability data, so he wants to record what comes in the package and which address it talks to.

The listing for the groundcover plugin in the Claude marketplace answers this under the heading "What's included". It names three items:

- `groundcover`, a connector that connects to `mcp.groundcover.com`.
- `discovery`, a component that discovers groundcover fields, values, entities, metrics and signal shape before a precise read-only query is written.
- `gcql-advanced`, a component that composes non-simple gcQL queries for groundcover's read-only public query tools.

His inventory entry therefore has one host, `mcp.groundcover.com`, and two components, one for learning what the data looks like and one for writing complex queries.